**Share: which Claude plugins stay turned off**

**Share** delivers many Claude plugins in a turned-off state, and they stay off until the recipient turns them on. The rule depends on the plan. On a Team plan, it covers anything you share. On an Enterprise plan, it covers a plugin with more than one skill, and a plugin with commands, agents, hooks, or connectors. Anything that reaches a person only through a user group also stays off until that person enables it.